**`/federation_rules/{federation_rule_id}/workspaces`**

The `/federation_rules/{federation_rule_id}/workspaces` sub-resource of the beta Claude API enables an existing federation rule for additional workspaces, beyond the one `workspace_id` given at creation. On the returned rule object, `workspace_ids` lists the tagged IDs of the enabled workspaces and is the preferred field. The singular `workspace_id` there is a legacy single-workspace binding. Older rules that carry only that legacy binding may return an empty `workspace_ids`.